Soft-looking faces are the reason the QuickDesign skill in anthropics/claude-plugins-community passes over `720p` for UGC (user-generated-content style) video, even though it calls that setting meaningfully cheaper. Its default for all such work is `1080p`, the highest of three available resolutions, with `480p` as the lowest. The model these settings apply to is Seedance 2.0 Reference-to-Video, slug `seedance-2.0-r2v`.